**Decision guide: does this error stop the turn or end the scripts?**

In a Claude Managed Agents session with async tools (beta, header `managed-agents-2026-04-01`), the agent runs scripts that make its tool calls. Errors fall into two groups. After most stops, scripts stay open and keep working. Other errors aren't stops at all: the server ends the thread's scripts and closes their calls. An `exhausted` error below means a `session.error` event whose `retry_status` type is `exhausted`.

Ask these questions about the error.

1. **Did a `session.error` event end the turn because of a safety check by Anthropic?** Then it isn't a stop. The scripts end and their calls close.
2. **Is it `exhausted` because the thread isn't allowed to run, or isn't allowed to use its model?** Again the server ends the scripts and closes the calls.
3. **Is it about an image, a document, a URL, or a file that the Messages API can't accept?** The answer depends on the thread. On a subagent's thread, such an `exhausted` error ends the scripts. On the primary thread, it is a stop.
4. **Is it one of the two causes of `model_request_failed_error` that the Managed Agents errors page lists?** On the primary thread, both count as stops, since each is an `exhausted` error from a model request.

The script-ending errors named here are examples rather than a complete list. To confirm that a call was closed, look for a server-written result with `is_error` set to `true`.